An IT manager at a retail chain expects to move the company's Claude usage from Amazon Bedrock to Microsoft Foundry next year. She dreads asking two hundred developers to reconfigure Claude Code on their laptops, and she has begun drafting a migration checklist to email out.

Running Claude Code through a gateway, a proxy between Claude Code and the model provider, can make that email unnecessary. The provider behind a gateway may be Anthropic's API or a cloud provider such as Amazon Bedrock, Google Cloud's Agent Platform or Microsoft Foundry. Switching among them requires no changes on developer machines, on one condition: the gateway must be Claude apps gateway (Anthropic's self-hosted gateway, included in the `claude` binary) or another gateway that exposes a single Anthropic-format endpoint.